Ravi, a student building his thesis project, left Claude Code working toward passing tests and hit his claude.ai usage limit partway through. He sees a notice starting with `Goal paused` and fears he has to set everything up again.

His goal is still set. The `/goal` command keeps Claude working until a completion condition is met, and in an interactive session on Claude Code v2.1.269 or later it pauses after a failure that a retry would only repeat. Such failures include an API rate limit, a claude.ai usage limit, and a hook that ended the turn. The `Goal paused` notice names the cause.

If Ravi's session is waiting to continue automatically when the usage limit resets, Claude resumes work toward the goal at that time. He can also send a message at any time to start the next turn immediately.